**Letting only Lead Maintainers propose MCP governance amendments seems restrictive. What's the justification?**

SEP-2085 (created 2025-12-05) aims to balance stability with adaptability in the Model Context Protocol project. Restricting proposals to Lead Maintainers prevents the churn that frequent amendment proposals would cause, while the people with the deepest investment in the project can still drive necessary changes. Lead Maintainers can't amend the structure alone, however. Two-thirds of all Core Maintainers must approve, so that an amendment has broad support among those actively governing the project. Opening proposals to any maintainer was considered, but it could lead to governance instability. SEP-2085 is Final and records the accepted design without later changes.